Finding nothing counts as a successful outcome for the web search tool on the Claude Messages API. If a query runs correctly and no pages match, the response carries no error object and no `error_code` for that search. Code that parses results should handle zero entries separately from failures, which arrive as one `web_search_tool_result_error` object. The no-match case is signaled by a `web_search_tool_result` block with an empty `content` list.